`/commercial-legal:review`, in Anthropic's Commercial Counsel plugin, begins by loading the team's playbook from `~/.claude/plugins/config/claude-for-legal/commercial-legal/CLAUDE.md`. Should that file still hold placeholders, the skill directs Claude to stop and prompt the user with this message: "Run `/commercial-legal:cold-start-interview` first — I need to learn your playbook before I can review against it." The cold-start interview is the first-use conversation that writes the team's practice profile.